While reviewing a teammate's pull request for a ferry operator's Android app, Henrik notices that the code for booking a call back was copied from the text conversation code, identifier field and all. He wants to check whether that field should really be the same.

According to the Android Contact Center examples in the partner-built Zoom plugin (GitHub repository anthropics/knowledge-work-plugins), it differs. The `ZoomCCItem` passed to `init` names the identifier with `entryId` for chat and video, as in `entryId = chatEntryId` or `entryId = videoEntryId`. The scheduled callback service uses `apiKey` instead:

```kotlin
service.init(
    ZoomCCItem(
        apiKey = callbackApiKey,
        sdkType = ZoomCCIInterfaceType.SCHEDULED_CALLBACK,
        serverType = CCServerType.CCServerWWW
    )
)
```

Henrik's review comment asks for `entryId` to be replaced with `apiKey = callbackApiKey` in the callback code, so that it follows the example, while the chat and video code keeps `entryId`.